**Q: Quick check: IaC is for keeping environments the same everywhere, and GitOps is for being able to trace and undo changes. Correct?**

That matches how Anthropic's Code Modernization Playbook divides them. It says Infrastructure as Code (IaC) ensures consistent environments from development through production, while GitOps practices provide auditable, reversible changes. Note that the playbook applies the GitOps benefit to both code and infrastructure.

Both appear among the modern development practices that, in the playbook's account, accelerate time-to-market by eliminating manual handoffs and reducing coordination overhead. The playbook adds that these practices make experimentation safe and turn failure into a learning opportunity rather than a crisis.